**Sending version, beta and workspace values with a thread stream request**

A request that streams a Managed Agents session thread's events can state an API version, list betas and name a workspace, all through optional headers. The version is a string, such as `2026-10-21`. The betas form an array of `AnthropicBeta`, such as `managed-agents-2026-04-01`. The workspace ID is a string. On the Claude API's beta Stream Session Thread Events endpoint, these values go in `anthropic-version`, `anthropic-beta` and `anthropic-workspace-id`, respectively.